**Operating a Claude Enterprise MCP tunnel from plain Kubernetes manifests**

Teams that deploy the tunnel stack with `kubectl apply`, including through Kustomize, work under two rules that pull in different directions.

The first rule borrows from Helm. Where `kubectl apply` has no instructions of its own, the Helm instructions apply, as they do for Argo CD. Helm commands use `values.yaml` and the name `mcp-tunnel` unless a step says otherwise, and an install with another install name substitutes that name.

The second rule sets a limit on the borrowing. Every `kubectl apply` install uses the "Your own server certificate" option, so the check for automatic renewal is skipped. You set the expiry dates of the server certificate and of its certificate authority (CA). Before those dates, you renew the certificate and replace the CA yourself. An engineer who reaches the renewal check by way of the Helm instructions should leave it out for this kind of install.

Routine work beyond certificates is short to state. To deploy a new route or setting, apply a change to the install. On Helm, an install that must run at the tunnel client limit needs its rollout strategy changed. When a tunnel is retired, remove it.

One event overrides the schedule. If a tunnel credential leaks, respond to the leak before anything else, even when a certificate renewal is due the same day. That priority also holds for a research preview tunnel.